**Questions and answers about the Zoom plugin's Linux Meeting SDK guide**

*Where is the guide kept, and what does it cover?*
It is the file `partner-built/zoom-plugin/skills/meeting-sdk/linux/linux.md` in the anthropics/knowledge-work-plugins repository on GitHub, part of the partner-built Zoom plugin for Claude. It explains how to bring Zoom meeting capabilities into Linux applications, with headless meeting bots and server-side integrations as the stated uses.

*Where does the SDK itself come from?*
The guide directs developers to the Zoom Marketplace at marketplace.zoom.us. The download is an archive whose name follows the pattern `zoom-meeting-sdk-linux_x86_64-{version}.tar`, and it is extracted before the project is set up.

*How is the demo program compiled and started?*
Work starts in the `demo` folder, where `cmake -B build` is run. The developer then moves into `build` and runs `make`, and finally changes to `../bin` and launches `./meetingSDKDemo`.

*In what form does raw video reach the application?*
Each frame is delivered as a `YUVRawDataI420` object. The guide states that the format is YUV420, also called I420, and that the data is planar and contiguous, without strides.

*How large is each plane of a frame?*
The dimensions come from `GetStreamWidth()` and `GetStreamHeight()`. The Y plane, read through `GetYBuffer()`, is width × height bytes long. The U plane from `GetUBuffer()` and the V plane from `GetVBuffer()` are each (width/2) × (height/2) bytes long.